The loop that a junior developer wrote to print his organization's Claude roles prints three field names instead of role names. He assumed the response was a plain list and iterated over it directly.

The List Compliance Roles endpoint of the Claude Compliance API (`GET /v1/compliance/organizations/{org_uuid}/roles`) returns an object with three top-level fields. `data` is an array of role objects, `has_more` is a boolean, and `next_page` is a string or null:

```json
{
  "data": [
    {
      "id": "rbac_role_01SGBg3kEnZrdsVR2QmyJbvD",
      "created_at": "2025-03-12T18:22:41.123456Z",
      "description": "Full administrative access to organization settings and members",
      "name": "Organization Admin",
      "updated_at": "2025-03-14T09:05:17.456789Z"
    }
  ],
  "has_more": true,
  "next_page": "cGFnZV90b2tlbl9leGFtcGxlXzE3MzQ1Njc4OTA="
}
```

His loop should run over `data`. The other two fields describe paging: whether more records exist, and the token that retrieves them. His code must allow `next_page` to be null.